Memory alone, among the three context-management patterns for long-running Claude API agents, reaches beyond a single session. Claude reads and writes files in a memory directory, and what it stores there survives process restarts. The other two patterns are confined to one session: context editing prunes stale turns, and compaction summarizes earlier context when the conversation nears the context window limit.